A client validating a plugin marketplace `.zip` may skip the Plugins API beta header, `anthropic-beta: ce-plugins-2026-09-01`, provided it sends a version header. The example call to Validate Plugin Marketplace Archive takes that route and passes its Admin API key (scope `read:plugins` or `write:plugins`) as a bearer token:

```bash
curl https://api.anthropic.com/v1/organizations/plugin_marketplaces/validate_archive \
    -H 'Content-Type: multipart/form-data' \
    -H 'anthropic-version: 2026-10-21' \
    -H "Authorization: Bearer $ANTHROPIC_API_KEY" \
    -F 'archive=@/path/to/archive'
```

The header that becomes mandatory in this case is `anthropic-version`. The call works only for Claude Enterprise organizations, never for Claude Platform (Claude Console) or HIPAA-readiness organizations.